A retired teacher newly admitted to an AI browser trial had her email, a recipe blog, and her online banking open in different tabs, and she was unsure where it was sensible to let the assistant work. Anthropic's August 2025 announcement of the Claude in Chrome pilot, an extension that lets Claude act in Chrome for the user, gave guidance on this. Anthropic recommended starting with trusted sites and always being mindful of the data visible to Claude. It advised avoiding Claude in Chrome on sites that involve financial, legal, medical, or other types of sensitive information, which would cover the banking tab. For more, Anthropic pointed users to a detailed safety guide in its Help Center. The caution related to prompt injection, where hidden instructions in pages or emails trick an AI into harmful actions.